Four models, Claude Haiku 4.5, Claude Opus 4.5, Claude Sonnet 4.6 and Claude Opus 4.6, open their visible reasoning text with a few lines that carry more detail than what follows. Arrival time is model-dependent as well: some models stream the text during thinking, and others send it once the reasoning has finished. Both traits belong to the thinking summary that the Claude API puts in the `thinking` field under `display: "summarized"`.